I420 is the planar memory layout of YUV420 described in the Zoom plugin's Raw Video Capture example for the Zoom Video SDK on Windows. It stores three planes in order. The Y plane carries luminance (brightness) at full resolution and takes width × height bytes. The U plane carries blue-difference chrominance, and the V plane carries red-difference chrominance. Both U and V are stored at quarter resolution, so each takes (width/2) × (height/2) bytes.